**The agent loop still runs at Anthropic when I self-host the sandbox. Doesn't that leave them as my safety net?**

Not for what happens on your side. With Claude Managed Agents and `config.type: "self_hosted"`, Anthropic orchestrates the loop while bash, file operations and code run on your infrastructure. That split leaves four things Anthropic cannot do. It cannot fast-revoke an environment key (`ANTHROPIC_ENVIRONMENT_KEY`, the worker's credential for the work queue) after a leak. It cannot verify your container image or your supply chain. It cannot sandbox tool execution inside your container. It also cannot enforce retention once tool output has reached your infrastructure. The matching controls are yours: key custody and rotation, checks on your image, container hardening with least privilege for the tool process, and your own log retention and redaction.